**Q: I came across something called process-optimization in one of Anthropic's repos. What is it, and where does it live?**

It is a skill in the Operations plugin, which Anthropic publishes in the GitHub repository anthropics/knowledge-work-plugins. The skill is a file of instructions for Claude, stored at `operations/skills/process-optimization/SKILL.md`, and its purpose is to analyze existing business processes and recommend improvements. The Operations plugin is primarily designed for Cowork, Anthropic's agentic desktop application, though it also works in Claude Code. These commands install it:

```bash
claude plugin marketplace add anthropics/knowledge-work-plugins
claude plugin install operations@knowledge-work-plugins
```